Glob and Grep are Claude Code's built-in search tools: Glob finds files by name pattern, and Grep searches file contents. On Windows, Glob belongs to the default tool set. On macOS, Linux, and WSL, Claude Code leaves both tools out by default, and Claude runs `find` and `grep` through the Bash tool instead. Inside Claude's shell those commands are embedded versions of `bfs` and `ugrep`. Hooks and permission rules therefore see these searches as `Bash` calls.